**`DISABLE_TELEMETRY` with Claude apps gateway**

`DISABLE_TELEMETRY` keeps off the startup events that the Claude Code CLI sends to Anthropic before a developer's first sign-in to Claude apps gateway. While signed in to a gateway, the CLI disables its own usage analytics and error reporting. Before that first sign-in, startup events still go out, including on machines whose managed settings force gateway sign-in. Administrators should deliver `DISABLE_TELEMETRY` in the same client-side managed settings, the ones deployed to the developer's machine, that force gateway sign-in.